While writing onboarding copy for a bug-bounty triage tool, a product manager drafts the line "Connect your Anthropic account to unlock extra access." The tool runs on Claude and sends an ID for each customer on its requests.

That line promises too much. Linking a user profile in Anthropic's Verification Portal approves nothing by itself. It connects the user profile, which identifies one end customer's traffic, to that customer's Anthropic organization. If the organization is approved for a program, the program then applies to requests that carry the user profile's ID.

Cyber Verification Program access levels are the exception. The end customer has to turn them on for each linked user profile on the program's page in the portal, and a level applies only where Anthropic allows it for the platform. Accurate copy says that connecting lets the organization's approved programs apply through the tool.